**Q: Need to detect Zoom's MP4 encoder process from C++ on Windows. What approach works?**

Enumerate running processes and match the name `zTscoder.exe`, the encoder Zoom uses for local recordings. The partner-built Zoom plugin's Windows example (anthropics/knowledge-work-plugins) includes `<windows.h>` and `<tlhelp32.h>` and defines a helper:

```cpp
#include <windows.h>
#include <tlhelp32.h>

bool IsProcessRunning(const std::wstring& processName) {
    PROCESSENTRY32 entry;
    entry.dwSize = sizeof(entry);

    HANDLE snapshot = CreateToolhelp32Snapshot(TH32CS_SNAPPROCESS, 0);
    if (snapshot == INVALID_HANDLE_VALUE) return false;

    if (!Process32First(snapshot, &entry)) {
        CloseHandle(snapshot);
        return false;
    }

    do {
        if (std::wstring(entry.szExeFile) == processName) {
            CloseHandle(snapshot);
            return true;
        }
    } while (Process32Next(snapshot, &entry));

    CloseHandle(snapshot);
    return false;
}
```

It sets `dwSize` on a `PROCESSENTRY32`, takes a process snapshot, and walks it with `Process32First` and `Process32Next`, comparing each `szExeFile` to the requested name. `CloseHandle` releases a valid snapshot before every return that follows.